**Q: I work at a legal clinic, and a friend of mine is an agency attorney. Neither of us has partners or a GC. How does the ip-legal plugin's onboarding handle people like us?**

Both of you would choose the same practice setting, "Government / legal aid / clinic," in the cold-start interview of the ip-legal plugin from Anthropic's claude-for-legal repository. That option brings questions about supervision structure and any restrictions on your practice. From there the skill treats you differently. Legal aid and clinic users are routed toward supervision-model questions: who supervises, and when does a matter go up to the supervising attorney? For government users, Claude is told to adapt the approval questions to the approval chain inside the agency or office.